**List Workspaces is one short of what I expected. Bug?**

Most likely the missing entry is the default workspace, and that is intended behavior. For a Claude Console organization, List Workspaces leaves the default workspace out unless you ask for it with this parameter:

```
include_default=true
```

The omission matters when you match workspace names to results from the beta Usage and Cost Analytics API. Rows there report the default workspace under its own `wrkspc_` ID, so a list fetched without `include_default=true` has no entry to match those rows against. With the parameter set, the default workspace is returned along with the others.